**Q: Which span should a query read to learn the model and token usage of a compaction, now that we're moving off the Claude API OpenTelemetry beta?**

Read them from the `anthropic.model_request` spans that sit under each `anthropic.compaction` span. If a saved query, alert or report written during the beta takes a compaction's model or token usage from the `anthropic.compaction` span itself, the migration step is to point it one level down.

In practice, find the `anthropic.compaction` span in your observability platform, then select the `anthropic.model_request` spans nested beneath it and take the model and usage from those. This change concerns the spans that the Claude API exports to your telemetry destination. It is separate from the field renames in the telemetry destinations API responses, such as `delivery_health.traces.last_error`.